Suppose an identity provider issues JWTs whose `exp` is 2 hours after their `iat`. Under default settings, such tokens fail verification in Claude Platform's Workload Identity Federation, because the span from `iat` to `exp` may be no more than 1 hour. The limit is adjustable per issuer: open the Claude Console and change that issuer's configured maximum lifetime for incoming JWTs.